A marketing manager and a software engineer at the same company both want to write better instructions for Claude. The engineer wants concepts backed by worked examples. The manager has less time and spends her day in spreadsheets.

Anthropic's prompt engineering tutorials came in two forms that match these two people. According to a reference answer in the Claude Cookbook's retrieval augmented generation guide, published July 2, 2024, Anthropic offered a GitHub tutorial that covers prompt engineering concepts with examples, and a Google Sheets tutorial that is a lighter-weight version.

On that description, the engineer takes the GitHub tutorial for its concepts and examples. The manager takes the Google Sheets version, which is the lighter of the two. The description reflects what was offered as of July 2024.